**Finding out whether Claude can reach a tool from a Slack channel**

Before asking Claude about Salesforce leads or a policy doc stored in Confluence, a marketer needs to know whether the Slack channel is linked to that tool. Claude Tag calls these links connections, and adding one that a channel lacks is a task for an admin. Learning what is already in place takes a single message in the channel itself: post `@Claude what can you access from this channel?` and compare the reply with the tools that your prompt depends on.